# Two engineers discuss waiting and timing on Claude Sonnet 5.6

**Priya:** Our chat window goes quiet while Claude Sonnet 5.6 thinks. It didn't on Claude Sonnet 5.5.

**Tomas:** You're streaming with `display: "summarized"`. Claude Sonnet 5.5 sends each thinking summary during the reasoning, and Claude Sonnet 5.6 holds it until the reasoning is over. The remainder of the response streams as before. The client has to show progress in that gap and avoid timing out.

**Priya:** Can I show something more useful than a spinner?

**Tomas:** Try `display: "titles"`. Claude Sonnet 5.6 can then stream thinking titles, which are short labels saying what it's working on. They take the place of the summary, so you don't get both. They're in beta on Claude 4 and later models.

**Priya:** Here's another oddity. I asked how long a database migration would take, and the estimate was far shorter than our team could manage.

**Tomas:** Claude Sonnet 5.6 builds rough estimates from its writing speed, and it usually assumes that it's the one doing the task. Its plans might also skip timelines and waiting periods, like the ones in a rollout. Ask for a timeline and say that your team will do the work.

**Priya:** How does it know its speed? We don't send a system prompt.

**Tomas:** The API adds a short note with the approximate speed to the system prompt, and the model gets it even when you send none. There's no request parameter that turns it off.

**Priya:** Do we pay for that?

**Tomas:** The note's text isn't billed. It does count toward the context window and any task budget, and the model might mention its speed or repeat the note.